# Checklist: middleware that rewrites Claude API requests containing thinking blocks

Gateways and history trimmers modify `messages` on the way to the Claude API. Thinking blocks, the signed records of Claude's reasoning in assistant messages, limit what such code may do. Check each transformation against this list.

## Must never happen (400 error)

- [ ] Changing the text or the order of a run of thinking blocks, or removing some blocks from the run.
- [ ] Folding an assistant reply, thinking block included, into a `user` message.
- [ ] Attaching `cache_control` to a thinking block, as a rule like "mark the last block" could do.
- [ ] Cutting the history so that a thinking block is the final thing in the request.

## Allowed, with conditions

- [ ] Removing thinking from earlier turns is fine only outside a tool loop, and never for a block positioned between two retained blocks. Passing everything through on a later user turn is the recommended default, since the API strips or retains blocks according to the model and charges only for the retained ones.
- [ ] Forwarding a thinking block that stopped early at `max_tokens` is accepted when a `user` message follows.

## Has no effect

- [ ] Writing a placeholder into an empty thinking block does nothing, because the API ignores the added text.

## Needs care on models with preserved thinking

- [ ] These models tie a thinking block to what came before it: the system prompt, the tools and the earlier messages. Middleware that alters any of the three touches context that the block depends on, even if it leaves the block itself alone.